Less than a week was what Rakuten needed to put agents to work in product, sales, marketing, and finance. The agents were plugged into the company's own task system as well as Slack and Microsoft Teams. Anthropic's July 2026 article on Rakuten reports that this rollout took place when Claude Managed Agents arrived.